`r2.diagnostics` holds the cache diagnostics result in the Claude API Python SDK, where `r2` is a response whose request passed a previous response's `id` as `previous_message_id`. On such a turn, `None` means no divergence was detected. A `cache_miss_reason` of `None` means the comparison is still pending. Otherwise, `cache_miss_reason.type` gives the reason for the prompt cache miss.

```python
diagnostics = r2.diagnostics
if diagnostics is None:
    print("No divergence detected.")
elif diagnostics.cache_miss_reason is None:
    print("Comparison still pending.")
else:
    print(f"cache_miss_reason: {diagnostics.cache_miss_reason.type}")
```